**Textbook passage: matching a token to a workload**

In Workload Identity Federation on the Claude API, an *issuer* signs identity tokens for workloads, and a *federation rule* decides which of those tokens can be exchanged for a short-lived access token. A well-written rule accepts one workload's tokens and no others.

The first tool is `claims`, the named values inside a token. Useful ones identify the repository, its owner, the branch or environment, and the event that triggered the run. Where a claim holding an ID exists, choose it over a name: after a rename or a deletion, somebody else can reuse the name. In Anthropic's Terraform provider, a GitHub Actions match looks like this:

```hcl
match = {
  claims = {
    repository_id       = var.github_repository_id
    repository_owner_id = var.github_repository_owner_id
    ref                 = "refs/heads/main"
    event_name          = "push"
  }
}
```

The second tool is `subject_prefix`, which suits an issuer that writes the token's subject in one consistent format. A good prefix names your organization or project plus the branch or environment. Despite its name, the value has to equal the entire subject unless it ends in `*`.

Shared issuers raise the stakes. A hosted CI service's issuer serves many customers, and a rule that omits your own organization, project or repository would let in tokens from all of them. The API refuses such rules for certain shared issuers, GitHub Actions and GitLab.com among them, but you shouldn't count on that check elsewhere. On GitHub Actions, `repository_id` is the claim that identifies your repository.

Two further fields are usually left alone. Set `audience` only when your workloads mint tokens with a custom audience. Prefer `workspace_id`, and reserve `applies_to_all_workspaces` for a rule that must cover every workspace in the organization.